**Finding the exact lines on a dense PDF page**

Analysts at Wei's investment research team ask Claude about long annual reports. His app tells them an answer came from a given page, and they complain about scanning crowded pages for the sentence.

This is a limitation of PDF citations in the Claude API: the location returned is page numbers only. Such a citation has the type `page_location`, with `start_page_number` and `end_page_number`, and it also carries `cited_text`, the quoted passage. The remedy is a third-party library that matches the returned cited text against the page contents, so the app can draw attention to it.

Wei first gathers the PDF citations in Python, where `response` comes from `client.messages.create`:

```python
pdf_citations = []
for content in response.content:
    if hasattr(content, "citations") and content.citations:
        for citation in content.citations:
            if citation.type == "page_location":
                pdf_citations.append(citation)
```

He then searches the cited pages for each `cited_text`.